Lena maintains an open-source MCP client and is deciding whether support for long-running background jobs should stay a side module or be treated as a basic part of her design. What she needs to know is where the protocol intends to put that capability.

The capability is Tasks, MCP's foundation for durable asynchronous execution, which exists as the `io.modelcontextprotocol/tasks` extension. One success criterion of the MCP Tasks and Events Working Group is that Tasks becomes fully stabilized, guided by implementation feedback, and is promoted out of extension status into the core MCP protocol. This is a goal rather than a finished change: the matching work item is In Progress. Since the stabilization depends on feedback from implementers, Lena's experience building against the extension is the kind of input the group collects. Its specification is SEP-2663.